`oak-curriculum-principles-mcp-enabled` belongs to the Oak National Academy plugin for Claude. It grounds Oak's six curriculum principles (knowledge and vocabulary rich, sequenced and coherent, evidence-informed, flexible, diverse, and accessible) in Oak's live curriculum data, and it does so by using the Oak Curriculum MCP server. It is meant for creating or reviewing a curriculum, unit, lesson or resource.